A birdwatching forum written in PHP posts weekend outlooks, and its maintainer wants to catch cut-off posts and retry them. He typed `max_tokens` as the array key out of habit.

The PHP SDK tool runner (beta), which handles Claude's tool-calling loop, uses camelCase keys that match the named parameters of `toolRunner()`. The key is `maxTokens`, both for reading and writing. Truncation shows up in `$message->stopReason`, compared against the enum's `->value`:

```php
use Anthropic\Beta\Messages\BetaStopReason;

foreach ($runner as $message) {
    if ($message->stopReason === BetaStopReason::MAX_TOKENS->value) {
        $current = $runner->getParams()['maxTokens'];
        if ($current >= 8192) {
            break;
        }
        $doubled = min($current * 2, 8192);
        $runner->setMessagesParams(['maxTokens' => $doubled]);
    }
}
```

Calling `setMessagesParams()` inside the loop makes the runner skip its automatic append. The truncated message is dropped and the next iteration retries with the larger budget, until the 8192 ceiling is hit.